Which work-product header appears on a trademark triage memo, and whether a non-lawyer gate applies, depends on whether the user's role is lawyer or non-lawyer. Default jurisdictions come from the "registered in" and "enforce where" entries, and the available integrations and the decision posture on subjective legal calls are also looked up in advance. All of these are drawn from the practice profile at `~/.claude/plugins/config/claude-for-legal/ip-legal/CLAUDE.md`, which the `clearance` skill of Anthropic's `ip-legal` plugin (anthropics/claude-for-legal repository) loads first.